Mei Ling runs a cleanup script that adds an owner note to every bot identity on her spreadsheet. Most calls succeed, but a handful come back with HTTP 400, and those rows all belong to bots her team retired last quarter.

The script calls the Claude API's Update Service Account endpoint, `POST /v1/organizations/service_accounts/{service_account_id}`, which edits service accounts, the named non-human identities of an organization. Archived service accounts cannot be updated, and an attempt returns 400. The retired bots were archived, so the endpoint refuses the change whether it concerns `description` or `organization_role`.

Mei Ling fixes the script by removing archived accounts from its input and keeping only the active ones. The service account object includes `archived_at` and `archived_by_actor_id` fields. As before, the calls use an OAuth access token with the `org:admin` scope.